**A certificate that names the new proxy address**

Suppose an administrator moves a Claude Code self-hosted Agent Proxy so that runners must reach it at a different address. The administrator needs a certificate naming that new address, and then goes through the runner setup a second time using it. The step being repeated is pointing runners at the Agent Proxy, and it applies whenever the proxy's address changes.